**Slow answers and shallow reasoning share one dial**

Two opposite complaints about a Claude API integration lead to the same setting. When responses take too long or cost too much, turn the level down, which scales back thinking along with everything else in the response. When Claude should think more often or more deeply, turn it up, then steer thinking from the prompt. The setting is effort, at `output_config.effort`. The `thinking` field has another job: it determines whether thinking blocks are used.